**Q: Only getting 100 rows of plugin usage back. Do I pass page=2 for the rest?**

No, `page` isn't a page number. On the Claude API's beta `GET /v1/organizations/analytics/plugins` endpoint, it takes an opaque cursor, which you copy unchanged from the `next_page` field of the previous response.

You are seeing 100 rows because that is the default for `limit`. It accepts any value from 1 to 1000 results per page, so raising it means fewer requests:

```
GET /v1/organizations/analytics/plugins?date=2026-03-02&limit=1000
GET /v1/organizations/analytics/plugins?date=2026-03-02&limit=1000&page={next_page}
```

Replace `{next_page}` in the second request with the cursor that the first response returned.